**Which Claude models does Anthropic currently recommend for the Claude API? I've lost track of the lineup.**

There are 18 current recommended models, spread over five families, and every one of them has Active status:

- **Claude Fable:** 5.2, 5.1 and 5
- **Claude Mythos:** 5.2, 5.1 and 5, for verified organizations only
- **Claude Opus:** 5.6, 5.5, 5, 4.8, 4.7 and 4.6
- **Claude Sonnet:** 5.6, 5.5, 5 and 4.6
- **Claude Haiku:** 5.5 and 4.5

Opus is the largest family, with six models, and Haiku is the smallest, with two. A static list like this one can age, so query the Models API when you need live capability data such as context window or maximum output tokens.